# Who holds the credentials, and who makes the call?

Authentication on Claude Platform on AWS is easiest to reason about by separating two roles: the process that possesses AWS credentials, and the process that sends API requests.

When one process plays both roles, it can sign requests with AWS Signature Version 4 (SigV4), and that is usually the simpler choice. A process able to generate a token locally already has everything SigV4 requires.

When the roles are split, the caller needs a credential handed to it. Typical callers are an LLM gateway, a serverless function, or a tool that accepts bearer tokens but cannot perform SigV4. For these, a short-term API key derived from AWS credentials takes the place of a long-lived key provisioned in the AWS Console.

AWS supplies token-generator libraries in three languages: JavaScript, Python and Java. Each reads credentials through the standard provider chain and returns a time-limited token, which is sent as `Authorization: Bearer <token>`. Permissions attach to the principal that generates the token. That principal needs what a SigV4 principal needs, two STS actions included, and additionally `aws-external-anthropic:CallWithBearerToken`.

Three limits bound the token's life, and the smallest applies: the requested duration, the expiry of the generating AWS credentials, and 12 hours, which is also the default. Credentials with 45 minutes left yield a token good for 45 minutes at most. The SDK has no automatic refresh for these keys, so expiry means generating another token and constructing another client.

One variable can undo the choice of SigV4. If `ANTHROPIC_AWS_API_KEY` is set and the beta SDK client is created without credentials, the client uses bearer authentication, since that variable ranks fourth in credential precedence, ahead of the default AWS credential provider chain in fifth place.